Credentials such as the Hugging Face token and the VoyageAI API key are read from Google Colab secrets in the Claude Cookbook's Python tutorial on retrieval-augmented generation (RAG) with Claude and MongoDB, published March 6, 2024. The notebook looks them up by the names `HF_TOKEN` and `VOYAGE_API_KEY`. What makes those stored environment variables reachable from code is the `userdata` object, brought in with this line:

```python
from google.colab import userdata
```